**Protecting client keys that Code sessions might read in Claude Desktop on 3P**

Commands run in a Code session of Claude Desktop on third-party (3P) may have access to the client certificate and private key stored on disk. That risk is why certificates are issued per device. Read permission should extend only to people who run Claude Desktop there. Where the operating system's certificate store won't release the key, a second certificate is issued in file form. These precautions cover the PEM files used for a gateway that requires a TLS client certificate (mutual TLS, or mTLS).